Identifying which agent to change, stating its version and supplying the new value are handled by separate arguments when PHP code revises an agent in Claude Managed Agents. Only the ID is passed by position, at the front. The version travels under the name `version:`, and a replacement system prompt travels under `system:`. All of these go to `$client->beta->agents->update()` in the Anthropic PHP SDK, version 1.0.0 or later.

```php
$result = $client->beta->agents->update(
    $agent->id,
    version: $agent->version,
    system: 'You review pull requests and always write tests.',
);
```